**Q: I'm hand-writing an MCP client over Streamable HTTP for the 2026-07-28 spec. Does the JSON-RPC body carry everything, or do my POSTs need special headers too?**

The body alone is not enough. The 2026-07-28 revision of the Model Context Protocol (MCP) specification made the standard MCP request headers `Mcp-Method` and `Mcp-Name` required on Streamable HTTP POST requests. The same change, SEP-2243, added support for custom headers taken from tool parameters through `x-mcp-header`. So there are two parts to plan for: the standard pair that your POST requests must include, and the `x-mcp-header` mechanism for headers that come from a tool's parameters. The requirement is stated for the Streamable HTTP transport.